`ant auth login --profile other-ws` signs the Claude Platform `ant` CLI in under a separate named profile, which is the way to add another workspace. A token issued by an interactive sign-in is scoped to one workspace at most, so each workspace gets its own profile and you switch among them. Choose the workspace in the browser, or bypass the picker with `--workspace-id`.

```bash
ant auth login --profile other-ws
```